Amara operates a gateway that her developers sign in to from Claude Code, and she wants the server to learn when someone signs out so that it can end the session too.

Claude Code supports this through a `revocation_endpoint` in the gateway's discovery document. When the endpoint is on the gateway URL's own scheme, host and port, `/logout` deletes the local gateway credential and also sends the stored tokens to that endpoint, so the gateway can end the session on its side. The developer's machine needs Claude Code v2.1.275 or later.

The request is best effort: sign-out completes on the developer's machine whether or not the endpoint answers. Amara should also check which server she runs. The Claude apps gateway server in the `claude` binary advertises no `revocation_endpoint`, and forcing sessions out there takes JWT secret rotation.